**I'm our church's admin and I assumed Pulpit AI only makes social media posts. Am I missing something?**

Social posts are only one of the outputs. Anthropic's case study on Pulpit AI describes a multi-format content feature, built with Claude, in which a single sermon can be transformed into devotionals, social media posts, e-books and discipleship materials. All of these start from the same uploaded sermon, and Pulpit AI returns 20+ pieces of content from it. The product also has a separate feature in which Claude analyzes sermon transcripts to pick moments for video clips.